**How do I check whether my release archive matches the Docker Compose quickstart for self-hosted Claude Managed Agents before I spend an afternoon on it?**

See whether the archive contains a `compose` directory. The quickstart's commands are written for a release that has one. An archive with no `compose` directory holds an earlier release, and the commands don't match it, so working through the steps with that archive isn't the way forward.

To get the current release, ask your Anthropic account team. If you are starting from nothing, run the quickstart with the archive of the current release. If you already have a deployment running on the earlier release, move it to the current one by following the upgrade procedure, titled "Upgrade self-hosted Claude Managed Agents."